Priya teaches a community screenwriting workshop and has written five labels on the whiteboard: No AI, Consultant, Tool Builder, Co-Creator and Medium. A student asks whether these run in a smooth scale or fall into groups, and she wants to answer correctly.

The labels come from the Claude Academy course "AI Fluency for Creative Work," where Lesson 7, "AI roles as Delegation outcomes," treats them as the five shapes a Delegation decision tends to take. They fall into two groups, separated by one clear line: whether AI-generated material appears in the final work the audience encounters. No AI, Consultant and Tool Builder sit together on one side of that line. Co-Creator and Medium sit on the other. Priya can draw a stroke on the board after the third label, which leaves three roles in one group and two in the other.